**Exiting too early on a finished turn**

"Your photo book layout is being generated," the print shop's assistant says, and then the program exits and the customer never hears the outcome. The loop treats every finished turn as the end.

With async tools on the Claude Messages API, a turn can end while a background call is still running. Anthropic's Python sample for `claude-opus-5-6` then waits up to 30 minutes for a running call to finish, sends the late (final) results and continues:

```python
MAX_IDLE_SECONDS = 1800

if not calls:
    add_response(response.content)
    late_results = take_finished(MAX_IDLE_SECONDS)
    if not late_results:
        return
    add_results(late_results)
    continue
```

Here `calls` holds the response's `tool_use` blocks, `take_finished` waits up to the given seconds and returns the results of finished calls, and the two `add_` helpers append to `messages`. The loop ends if nothing finishes within 1800 seconds, or if the turn ended with no call running.